**`incomplete_content` in a paused response**

`incomplete_content` is where a paused Resumable Messages response (beta, Claude API) puts output that was still unfinished at the pause, such as an `incomplete_text` item for a text block that was cut off. Blocks that did finish appear in `content`. When resuming, the client returns only the blocks from `content`. Items in `incomplete_content` are never sent back, since the API replays incomplete blocks itself once it receives the resumption token.